The Klaviyo plugin in the Claude marketplace has six profile tools in its listing:

```
get_profiles
get_profile
create_profile
update_profile
subscribe_profile_to_marketing
unsubscribe_profile_from_marketing
```

The names fall into three pairs. One pair is named for getting profiles, a second for creating and updating a profile, and a third for subscribing a profile to marketing and unsubscribing it from marketing.